Getting at a meeting record through Claude involves two kinds of operation, listing meetings and fetching their content. Listing is covered by `list_meetings` and `list_attended_meetings`. Retrieval is covered by `fetch_meeting` for the meeting itself, `fetch_meeting_notes` for its notes and `fetch_meeting_transcript` for its transcript. All five tools belong to Grain, which is offered in the Claude marketplace and which captures and transcribes meetings.